**Q: My agent said it would notify me, and nothing arrived. Is there any way to see from code whether it was sent, and why not?**

Inspect the output of the `PushNotification` tool. In the Claude TypeScript Agent SDK it returns delivery details:

```typescript
type PushNotificationOutput = {
  message: string;
  pushSent?: boolean;
  localSent?: boolean;
  disabledReason?: "config_off" | "user_present" | "no_transport";
  sentAt?: string;
};
```

`pushSent` and `localSent` tell you whether a push notification or a local notification was sent. When delivery was skipped, `disabledReason` explains why, using one of three values: `"config_off"`, `"user_present"` or `"no_transport"`. Only `message` is required. The other four fields, including the `sentAt` string, are optional, so guard for undefined when you log them.